An engineering manager notices that each of her six developers asks Claude Code for code reviews in a different way, and she wants a reason to spend an afternoon on saved prompts. Slash commands, which are prompts stored as Markdown files that Claude executes when they are invoked, address this problem.

According to the command-development skill in Anthropic's plugin-dev plugin, commands provide four things. Reusability means a prompt is defined once and used repeatedly. Consistency means common workflows are standardized. Sharing means commands can be distributed across a team or across projects. Efficiency means quick access to complex prompts.

Her concern falls under consistency and sharing. She can write one review prompt as a project command, the kind that is shared with the team, so that all six developers invoke the same instructions.